**Q: Our support tool lets operators pause a Claude Managed Agents agent, look at its output, then let it go on. I figured the workflow runs would pick themselves up once the operator closes the dialog. They sometimes just sit there. Why?**

Closing a dialog sends nothing to the session, and in Claude Managed Agents (beta) the dynamic workflow runs of a session that received `user.interrupt` might wait to be told to go on. Have your tool send a `user.message` asking the agent to continue:

```text
Please continue your runs.
```

Check the session status first. If it is `idle` with `budget_reached`, the message returns 400, so raise or remove the budget before sending it. A budget's amount is given in cents: "500" is $5.